"What to Ask (Quick)" is a checklist in the Zoom plugin for Claude's Meeting SDK web reference on join timeouts and browser restriction errors. It has five questions:

- Which browser and operating system are in use?
- Is the user behind a corporate proxy, VPN or firewall?
- Does the issue reproduce on a clean network, such as a mobile hotspot?
- Are any ad blockers or privacy tools enabled?
- Does the app use Client View (CDN, `ZoomMtg`) or Component View (npm, `ZoomMtgEmbedded`)?